# How to Finish a Rebuild: Feature Flag Teardown at Commure

Tanay Tandon of Commure described this practice in "The Claude Code guide for startups" (August 20, 2026). A feature flag is a switch in code that controls who gets a feature, and a PR is a pull request.

**1. Define done as removal.** Tandon's standard is that a rebuild is finished when the old path is gone, not when the new path ships. He said teardown work always lost prioritization fights in the past because it is tedious and delivers no features.

**2. Hand the removal to a Claude skill.** One of Commure's engineers invokes a skill with an instruction to the tune of this one:

```
for every feature flag already released to everyone, open a PR removing it and the associated code
```

The condition limits the work to flags already released to everyone.

**3. Review what comes back.** In Tandon's account the engineer reviews the results that the skill returns.

**4. Treat migrations as a plan and a fan-out.** Migrations that once ate a lot of dev cycles are, according to Tandon, "now a plan and a fan out, done in a couple of hours."

**A related Git mechanism.** In the same chapter, the guide illustrates git worktrees, though it does not attribute them to Commure. Its example repository, acme-web, has one object store and three checkouts that can be worked in simultaneously. Each linked worktree is an ordinary directory with its own checked-out branch, and all three share the single .git object store inside acme-web.